**My money is scattered across a couple of banks, some cards and a crypto exchange, and someone pointed me to Orla for use with Claude. Who is Orla for, and do I need a paid plan to hook it up?**

No paid plan is needed: a free Orla account is enough to connect it to Claude. Orla, found at orla.finance, keeps the books for people and small businesses whose money lives in more than one place, which matches your situation. The places that it names are banks, cards, cash, crypto wallets and exchanges, along with invoices going out and bills coming in.